**Decoded my Okta JWT and `sub` is something like `0oa1b2c3d4e5f6g7h8i9`, not my app's name. Did I misconfigure it?**

That value is expected. When an Okta service app gets an access token through the `client_credentials` grant, Okta fills the `sub` (subject) claim with the application's Client ID. The `iss` (issuer) claim holds the authorization server's issuer URL, such as `https://acme.okta.com/oauth2/aus1a2b3c4d5e6f7g8h9`.

Both values matter for Workload Identity Federation with the Claude API. The authorization server URL seen in `iss` is what you register as `issuer_url` on the Anthropic federation issuer, and the Client ID seen in `sub` is what the federation rule matches through `subject_prefix`.